**I've run single-cell analyses for years. For which kinds of experiments does Claude's scVI-Tools skill help the most?**

Four kinds stand out. The scVI-Tools skill bundle, a single Claude skill for deep learning-based analysis with scvi-tools, is particularly useful for researchers working with multi-batch experiments, multimodal assays such as CITE-seq and multiome, spatial transcriptomics, or scATAC-seq. The benefit is greatest when you need guidance on model selection, parameter tuning and best practices. Model selection matters because several tasks have more than one option in the bundle: spatial transcriptomics deconvolution alone covers DestVI, Tangram, cell2location and Stereoscope, and batch integration covers scVI and scArches.